Development cycles shrinking from weeks to hours, products shipped straight from the terminal, and founders without a technical background competing against established players from their first day: these were the effects Anthropic attributed to agentic coding tools in an article on Y Combinator startups published November 17, 2025. The tool it used as the example of this shift was its own Claude Code.